Cache isolation in Claude's prompt caching decides who can reuse a stored prompt prefix. At the organization level the rule holds everywhere: different organizations never share a cache, even when their prompts are identical. Below that level, the platform matters. The Claude API, Claude Platform on AWS, and Microsoft Foundry also separate caches by workspace, and each workspace there builds a cache of its own. Claude Models on Google Cloud (Google managed) and Amazon Bedrock isolate caches by organization only.